The advisor sub-inference, the separate model run behind the Claude API's beta advisor tool, is not streamed to the client. In a streaming Messages API response, the executor model first emits a `server_tool_use` block whose `name` is `"advisor"`. Once that block ends with `content_block_stop`, the executor's stream halts while the advisor model works. Standard SSE `ping` keepalives, sent roughly every 30 seconds, are the only traffic during the wait, and a brief consultation may finish before any ping appears.